**Q: We put our self-hosted Claude Code runners under the egress rule for the Agent Proxy. How do I test what it blocks without touching a live runner?**

Use a throwaway runner. The egress rule limits what runners can reach when they use the self-hosted Agent Proxy, which is in public beta. To test it, start a disposable container or VM from your runner image, under the same rule as your real runners and with the same hosts entry for the proxy.

If the throwaway is a VM and you also have a firewall outside the VM, leave that firewall's outbound rules off the throwaway. That way, only the egress rule blocks traffic. Then run the egress check script, `egress-check.sh`, from your own shell there.